**Deciding what to store beside each input**

When laying out test cases for a Claude-powered app, it is tempting to start by writing a correct answer for every input and then pick a grader that can use it. The build-eval workflow reverses that order. The grading method comes first, and the per-case data follows from what that method requires, which may be something other than a ground-truth answer. The field that holds this data in most cases is `expected`.